**A cluster policy won't let us give a server 6 GiB of memory. Are we blocked from running self-hosted Claude Managed Agents 0.20.0 on Kubernetes?**

You have an alternative. Where a quota or policy caps memory, 0.20.0 needs 6 GiB allowed for each server, or the server doesn't start. You can instead set `server.resources.limits.memory` to `4Gi`, which keeps the old limits on memory and on session size.

The setting is a chart value, so it goes outside `server.config`. Make the edit in the new release's files before the maintenance window. If you can get the quota or policy raised, allow 6 GiB per server; otherwise use `4Gi` and accept the old session size limit.